**In-flight errors in the Anthropic Python SDK**

`AnthropicError`, the root of the exception hierarchy in Anthropic's Python SDK, should be the base of anything raised while a request is in flight. The CLAUDE.md contributor guide of anthropics/anthropic-sdk-python lists the code this covers: credential providers, auth flows, middleware and transports. The reason lies in the send loop, which wraps any other exception as `APIConnectionError`, and an `APIConnectionError` gets retried.